**Which timeout setting counts for the Go SDK's streaming check?**

*We stay non-streaming for now and get `streaming is required for operations that may take longer than 10 minutes`. Context or option?*

The option. Give `option.WithRequestTimeout()` any non-zero value, directly on the Anthropic Go SDK client or on the request, and the error goes away. A context timeout has no effect on it.

Three cautions apply. Choose a value long enough for the response. An idle connection can still drop. And the default HTTP client stops waiting for response headers at 10 minutes, so a longer wait also needs your own client:

```go
client := anthropic.NewClient(
	option.WithRequestTimeout(15*time.Minute),
	option.WithHTTPClient(&http.Client{}),
)
```

Streaming with `client.Messages.NewStreaming()` remains the recommended way to avoid the error.